A platform architect has watched one AI coding assistant handle small jobs well, but her next project has more moving parts than a lone assistant seems able to manage. She asks what skill her group should build next.

The first of four 2026 priorities in Anthropic's 2026 Agentic Coding Trends Report speaks to this. It is mastering multi-agent coordination, which means getting several AI agents to work together rather than relying on one. The reason the report gives is capability: coordination of multiple agents is meant to handle complexity that single-agent systems cannot address. The report lists this among the areas that demand immediate attention from organizations planning their 2026 priorities, so the architect has grounds to treat coordination as a skill to master during that year.